**ZoomVideoSDK.WinForms: strengths noted in review**

ZoomVideoSDK.WinForms is the C# WinForms sample in the Zoom plugin's "UI Integration Guide for Zoom Video SDK Windows". The guide's review credits it with six good practices. Thread marshaling uses `InvokeRequired` plus `BeginInvoke` throughout. A 30fps frame-rate limit prevents UI overload. The sample calls `.Image?.Dispose()` before assigning a new bitmap, and it runs `LeaveSession` plus `Cleanup` in `OnFormClosing`. Its JWT token decoder handles URL-safe Base64 properly, and all operations are wrapped in try/catch.